A platform administrator named Viktor is writing a validator that catches typos in his teams' configuration files before they are sent to Claude. One team wrote `click` and another wrote `drag` when adjusting desktop actions, and he needs the real list of names.

Those files configure the computer toolset, `computer_toolset_20260801`, in Claude's beta Messages API. Its `configs` object holds overrides keyed by member name, and 17 keys are accepted: `type`, `cursor_position`, `double_click`, `hold_key`, `key`, `left_click`, `left_click_drag`, `left_mouse_down`, `left_mouse_up`, `middle_click`, `mouse_move`, `right_click`, `screenshot`, `scroll`, `triple_click`, `wait` and `zoom`. Neither `click` nor `drag` appears there, so his validator flags both and suggests `left_click` and `left_click_drag`.

One key deserves care. The `type` inside `configs` is a member of the tool family, distinct from the entry's top-level `type`, whose value is `"computer_toolset_20260801"`. Each member key is optional and may be null.